**The `ASK_FIRST` pattern for `confirm`**

`ASK_FIRST` is a set you define for the `confirm` approval callable of the beta computer toolset in the Claude Python and TypeScript SDKs. It lists the tools that need a person's consent. Filled with `type`, `key` and `hold_key`, it gates keyboard input, and `confirm` returns `True` for any tool outside it. Setting it to `KEYBOARD | CLICKS` puts clicks under review as well. `ask_user` is your own function in this Python code.

```python
from anthropic.tools.computer import BetaComputerConfirmContext

KEYBOARD = {"type", "key", "hold_key"}
CLICKS = {
    "left_click", "right_click", "middle_click", "double_click",
    "triple_click", "left_click_drag", "left_mouse_down", "left_mouse_up",
}
ASK_FIRST = KEYBOARD  # or KEYBOARD | CLICKS

def confirm(context: BetaComputerConfirmContext) -> bool:
    if context.member not in ASK_FIRST:
        return True
    return ask_user(f'Allow the "{context.member}" tool?')
```